**Decision guide: page, log or redirect a merge-queue problem**

The example merge-queue triage reference in Anthropic's anthropics/oncall-kit repository, whose content is fictional, separates problems that justify paging someone from those that do not. Depth below means the number of pull requests (PRs) waiting in the queue.

**The queue is fully stalled and depth is climbing.** Treat it as page-severity, following `ONCALL.md`.

**Commits per hour are high and the latest trunk build finished green.** This is a merge wave and not an incident, so triage says so and stops. Elevated wait time during a visible wave belongs in the morning log, and nobody is paged.

**Commits per hour are high but the trunk build is still running.** No conclusion is available yet. An unfinished build with no failures so far proves nothing, so the wave verdict cannot be given until that build finishes green.

**One PR keeps being evicted while its base races a high-merge-rate window.** The usual explanation is rebase churn, in which the PR goes stale mid-flight again and again. Suggest that the author merge during a quieter window, because this is not an infrastructure incident. The pattern is recorded as seen once and unverified (INC-119).

**A stuck PR at the head of the queue has just been evicted.** Allow one queue cycle, roughly 15 minutes in the example, for depth to start draining. If it does not, the head PR was not the cause. Return to the first checks, this time with capacity ruled in.